**Having used the raw Messages API before, I expect to build image blocks by hand. Same deal when Claude runs through Apple's Foundation Models framework?**

No hand-built blocks are involved. With Claude for Foundation Models, the beta Swift package for iOS 27, macOS 27, visionOS 27 and watchOS 27 (all in beta), you pass image content through the framework's standard session API. The package takes that content and converts it to the Claude API's image format for you.

Check the model first. Each `ClaudeModel` declares what it accepts, and image input is one of those capabilities. Models that include it declare the framework's vision capability. The Claude API's own image requirements for vision still apply to what you send.